`fto-triage`, the freedom-to-operate triage skill in Anthropic's ip-legal plugin, has Claude sweep four non-patent signals when they are available and the user allows it. They are competitor patent filings around the product area; known targeting of the technology class by non-practicing entities (NPEs), such as network-coding NPEs in the Eastern District of Texas, Delaware or the Western District of Texas; standards-essential declarations (IEEE, ETSI, 3GPP) if the product touches a relevant standard; and reported litigation (CourtListener/RECAP, Unified Patents, Lex Machina). None replaces a search, and the output marks each as a signal rather than an identified patent.